**`web_search` and `web_fetch` in the road trip planner**

`web_search` and `web_fetch` stay disabled on the agent in the road trip planner quickstart from anthropics/claude-quickstarts. The project's `CLAUDE.md` lists this as an invariant and explains that with the two tools on, the model answers from the open web. In that case the vault demo, in which the planner calls the National Park Service and Windy APIs with keys it never holds, proves nothing.